**The compaction summary call and Claude API safeguards**

Compaction on the Claude API relies on a call that writes a summary, and safeguards apply to that call. If they decline it, the response's `stop_reason` is `refusal` and no summary exists. Under threshold compaction the response includes a `compaction` block whose `content` is `null`. Fallback to another model doesn't run for a declined summary. The application should therefore keep the original messages.